**Troubleshooting: credentials left over from an earlier Claude Code login**

*Symptom: a warning right after signing in.*

```text
Sign in again to take your previous account or API key off the config file.
```

The config file is `~/.claude.json`. Any account you were signed in with earlier may still be stored in it, and so may an API key if a Console login created one on Linux or Windows. Sign in again from your shell:

```bash
claude auth login            # sign in again
claude auth login --console  # for a Console account
```

*Symptom: a warning after `/logout` or `claude auth logout`.*

```text
Your account or API key may still be in the config file. Run claude auth logout.
```

The sign-out took effect for this process. What Claude Code couldn't verify is that your account is gone from `~/.claude.json`, because the save failed to land or the file was unreadable during the check. On Linux or Windows, an API key created by a Console login may also still be there. Run `claude auth logout` in your shell to attempt the save again.

*Symptom: publishing or reading an artifact is refused, and the message names another credential.*

Artifacts need a claude.ai login that the session can use for them. The error may name a credential that takes precedence, such as a Console key saved by a previous `/login`, the `ANTHROPIC_API_KEY` variable, or an `apiKeyHelper` setting. Order matters for the fix: first remove that credential in the way the message describes, and only then run `/login`.